The clinical-trial-protocol skill in the anthropics/healthcare GitHub repository uses lazy, on-demand loading of its subskill files, the instruction files for individual steps. It tells Claude to read such a file only when the matching step is ready to execute, never in advance or "to prepare". For example, `references/01-research-protocols.md` is read when Step 1 needs to run. Steps are to run sequentially, not in parallel, and the protocol development Steps 2, 3 and 4 are executed in order.